A bakery's cake-order bot runs on Claude Sonnet 5.6, and its developer wants every message to end in a saved order. Requiring the order function produced a 400 error. Letting Claude choose among required functions did too, and changing the thinking settings made no difference.

Both attempts were forced tool use, meaning a `tool_choice` type of `tool` or `any`. Eight models reject both types with a 400 error regardless of thinking settings:

- Claude Sonnet 5.6 and 5.5
- Claude Opus 5.6 and 5.5
- Claude Fable 5.2 and 5.1
- Claude Mythos 5.2 and 5.1

On these models an alternative is needed. The developer leaves `tool_choice` at `auto`, which works on every model, and asks for the tool by name in a `user` message. Claude Sonnet 5.6 might still answer without calling it, so the code checks the response for a `tool_use` block.